`files.list` and `files.download`, both on `client.beta` in the TypeScript SDK, together retrieve what an agent saved to `/mnt/session/outputs/` in a Claude Managed Agents (beta) cloud session. The list is iterated with `for await` after the turn completes. It takes the session ID as `scope_id` and the beta header in `betas`; mounted input files are skipped through `downloadable`.

```ts
for await (const f of client.beta.files.list({
  scope_id: session.id,
  betas: ["managed-agents-2026-04-01"],
})) {
  if (!f.downloadable) continue;
  console.log(f.filename, f.size_bytes);
  const resp = await client.beta.files.download(f.id);
  const text = await resp.text();
}
```